Ten minutes before a call with a retail customer, an account manager for a pet-food supplier needs three things: what is forecast for that customer next quarter, what sold last quarter, and how uncertain the forecast is.

These are lookups of the kind handled by `truegradient-forecast-lookup`, a skill in the TrueGradient Planning Analysis plugin from the Claude plugin marketplace. The skill looks up the final forecast, actual sales or the forecast uncertainty interval in TrueGradient data. A request can be for a specific product, SKU, variant, category, brand, channel, customer, region or time period, so she can name the customer and the quarter when asking Claude.

According to its listing, the plugin answers from final, approved TrueGradient data only. It needs the TrueGradient connector, which is published in Claude's connector directory.